# Dividing cloud accounts between your traffic and your customers'

On Amazon Bedrock and on Claude Models on Google Cloud (Google managed), requests reach Claude from an AWS account or a Google Cloud project. A platform that serves end customers tags each request with a user profile ID, which identifies the customer to Anthropic. On these two platforms the tag resolves only if the sending account or project has been linked in Anthropic's Verification Portal. From an unlinked one, Anthropic has no way to connect the IDs to your user profiles, and the programs those customers hold have no effect on the requests.

This produces a two-part layout. Every account or project that sends user profile IDs belongs to the linked group, and its link points to one place: the organization that creates your user profiles. Your own usage lives in a separate account or project, and that one needs no link.

Plan the layout before linking, because you can't unlink an account or project yourself and a link can alter its access in two directions.

It can take access away. Whatever Anthropic had already given the account, a data retention exemption for example, may end when the link is made. For an account or project that holds access of its own, ask your Anthropic account team before you link it.

It can also extend access widely. On Claude Models on Google Cloud (Google managed), after your company accepts terms for zero data retention (ZDR), a linked project can give ZDR to all end customers in it. With no self-service unlink, removing the link isn't a way for you to undo that, so consider which customers share a project before it is linked.